**Q: Security topics in the CockroachDB plugin for Claude Code: what's covered?**

The CockroachDB plugin groups these under its security and governance skills. Its marketplace listing names five topics for that domain:

- audit logging
- TLS certificates
- SSO/SCIM
- CMEK encryption
- compliance documentation

Security and governance is one of 9 operational domains spanned by the plugin's 22+ structured skills. Apart from these skills, the plugin also has built-in safety hooks, which validate SQL before execution and check SQL files after edits to prevent destructive operations and catch anti-patterns.